Copied from an old project, two settings sit at the top of a currency converter's Python helper that Claude runs to fetch exchange rates: `TIMEOUT = 47` and `RETRIES = 5`. The developer can't say where either number came from.

Unexplained values like these are "voodoo constants" (Ousterhout's law). In an Agent Skill, which packages instructions and scripts for Claude, configuration parameters should be justified and documented. When the author doesn't know the right value, it is unclear how Claude would work it out. Self-documenting constants put the reasoning in comments:

```python
# HTTP requests typically complete within 30 seconds
# Longer timeout accounts for slow connections
REQUEST_TIMEOUT = 30

# Three retries balances reliability versus speed
# Most intermittent failures resolve by the second retry
MAX_RETRIES = 3
```

The developer replaces the inherited pair with values that each carry a written reason beside them.